The web-artifacts-builder skill, which guides Claude to build claude.ai artifacts with multiple files and modern web technologies, was illustrated with two apps in Anthropic's article of November 12, 2025. Without the skill, Claude produced a very basic whiteboard interface and a functional but very minimal task manager. With it, the whiteboard was cleaner and more featureful and supported drawing different shapes and text, and the task manager included a "Create New Task" form for setting a Category and Due Date on tasks.